**I assumed that once something is redacted in the self-hosted Agent Proxy, Anthropic can never see it. True?**

Not in every case. Redaction affects the check the proxy sends to Anthropic and leaves the forwarded request's values as they were. So when a session sends a request to one of Anthropic's own hosts, the real values you redacted still reach Anthropic or the provider that serves the site.

Both redact settings, `SELF_HOSTED_AGENT_PROXY_REDACT_HEADERS` and `SELF_HOSTED_AGENT_PROXY_REDACT_QUERY_KEYS`, have two further gaps. They don't touch request paths, and they don't apply to the GitHub traffic that the proxy relays, which goes to Anthropic with its values intact.